Hannah is a technical writer who has never shipped a line of software. Her VS Code workspace is a folder of Markdown user guides and loose meeting notes, and she assumed that a tool with "Code" in its name had nothing for her.

The Claude Code extension for VS Code serves writing as well as programming. Claude reads, creates, and edits the files in a project whether they hold code, documentation, or notes. Hannah opens her guides folder, opens a file, and uses the chat panel that the extension adds beside it. She might ask Claude to fix the typos in the open guide, or to draft a new page from her notes. By default Claude sees which file is open and what text she has selected, and it can search and read the rest of the project to answer.